A computer science student starts Claude Code in an offline VM with approvals switched off for the first time. A warning appears, he declines it out of caution, and the program closes. He thinks it crashed.

It didn't. The first time an interactive session starts with `bypassPermissions` mode enabled, Claude Code shows a warning dialog asking the user to accept responsibility for actions taken without permission checks. Declining makes Claude Code exit. Accepting sets `skipDangerousModePermissionPrompt` to `true` in `~/.claude/settings.json`, so later sessions skip the dialog.

To continue, he runs the command again and accepts:

```bash
claude --permission-mode bypassPermissions
```

In non-interactive mode no dialog is shown. The mode should only be used in isolated environments like containers, VMs, or dev containers without internet access.